Replit's MCP (Model Context Protocol) server, available as a plugin in the Claude marketplace, supports working on an app through conversation. According to its listing, users can iterate on their apps conversationally and can ask Replit Agent, which powers the server, questions about their project. A live preview URL is also accessible as the app builds. On the matter of prerequisites, the listing states: "No coding experience required."